**Q: Our champion at one account quietly left last quarter and I found out late. How does the Common Room account-research skill spot people joining or leaving?**

Arrivals and departures are detected differently. For arrivals, the account-research skill in the Common Room plugin tells Claude to flag any contact whose `jobChangeDate` is recent as a new arrival.

Departures need an extra step, because the skill's Contact query returns only current employees. Claude compares those results with `topContacts`, an Organization property listing up to 5 names and titles that can still include people who have left. For any `topContacts` entry that the Contact query didn't return, it fetches `currentCompany`. Anyone now at another company has left and gets flagged, especially a former champion.